**Opus, Sonnet or Haiku: the same beta status**

Whether an agent runs on `claude-opus-5-6`, `claude-sonnet-5-6` or `claude-haiku-5-5`, letting it call an OAuth-protected MCP server under its own identity is a beta capability, as it is on every model. It is reached through the Managed Agents API on the Claude API, and requests need `anthropic-beta: managed-agents-2026-04-01`. The feature is called workload authorization grants, and an organization has to request access to it.